**Q: My lookup tool needs an order ID, and it must not be optional. How do I tell a Claude Managed Agents agent that?**

Put it in `input_schema`, the field of a custom tool declaration that describes the arguments. List the argument under `properties` and name it in `required`. The field sits at the same level as `type`, `name` and `description` in the entry you add to the agent's `tools`:

```json
{
  "type": "custom",
  "name": "get_order_status",
  "description": "Look up an order in the internal fulfillment system by order ID.",
  "input_schema": {
    "type": "object",
    "properties": {
      "order_id": { "type": "string", "description": "The order ID" }
    },
    "required": ["order_id"]
  }
}
```

On a self-hosted sandbox (beta), the worker also needs a registered tool whose name is `get_order_status`.